Connection strings that reach different databases cause the migration or the server to fail when self-hosted Claude Managed Agents is upgraded from release 0.17.0 or earlier. The reference point is `store.database_url`. Compare the other strings against it while the old release is still running, and correct any mismatch in the new release's files. The two settings that have to agree with it, if they are set at all, are `store.control_database_url` and `store.listen_database_url`.